"Execute Tool" is the button in MCP Inspector version 2 that runs the selected tool of an MCP (Model Context Protocol) server. In version 1, the same button was labeled "Run Tool". The MCP Inspector is the browser-based testing interface included with the Python MCP SDK, and version 2 is what `mcp dev` now starts.